The earnings-analysis skill, from the earnings-reviewer plugin in Anthropic's financial-services repository, gives a rule of thumb for the price target decision in Step 10 of its workflow. If estimates changed significantly, meaning more than 5%, the price target usually changes. If they changed marginally, by less than 5%, the target may be maintained. A thesis that has strengthened or weakened may change the target even when the estimates did not change.